# Deleting an identity provider versus turning it off in Claude centralized management

Parent organizations with multiple identity providers (beta, on Enterprise plans and Claude Platform, with centralized management) can retire a provider by deleting it or by turning off its single sign-on (SSO) or directory sync. A directory is the set of users and groups a provider syncs through SCIM.

**Deleting.** The provider's domain routing and group-to-role mappings are removed, and its directory is disconnected. Anyone whose membership came only through that directory is removed at the next sync of a remaining directory. A parent organization's only identity provider can't be deleted; turning off its SSO or directory sync is the alternative.

**Turning off SSO in the setup portal.** Require SSO turns off on domains that route to this provider and to no other provider with SSO set up. Their users can then sign in without SSO.

**Removing the last connection.** Further effects follow when the last connected SSO or the last connected directory goes away, whether it is turned off or its provider is deleted while another provider remains.

| Effect | Last directory removed | Last SSO removed |
|---|---|---|
| Child organizations using directory sync | Switch to invite-only | Switch to invite-only |
| Organizations using just-in-time (JIT) provisioning | Not switched by this | Switch to invite-only |
| Require SSO on every domain of the parent | Not turned off by this | Turns off |

Invite-only provisioning means that admins add users by invitation. The switch doesn't reverse by itself: connecting a directory later leaves provisioning modes as they are until a child organization admin chooses SCIM directory sync or JIT again in that organization's admin settings.